**`error_code` values of `web_search_tool_result_error`**

`web_search_tool_result_error` is the error object that can appear as the `content` of a `web_search_tool_result` block in a Claude Messages API response. Its `error_code` is one of six values:

- `invalid_tool_input`
- `unavailable`
- `max_uses_exceeded`
- `too_many_requests`
- `query_too_long`
- `request_too_large`

An example of the object:

```json
{"type": "web_search_tool_result_error", "error_code": "max_uses_exceeded"}
```